**Two decisions the matter-workspace skill leaves alone**

The matter-workspace skill in Anthropic's employment-legal plugin (claude-for-legal repository) does not auto-route outputs. It tells the substantive skill, the one doing the actual work, which matter folder is active, and that skill decides where to write. Nor does it judge whether reading across matter folders is appropriate: it reads the `Cross-matter context` flag in the practice-level CLAUDE.md and obeys it.